An aquarium-care helper in Go gets replies that sometimes hold prose and sometimes a request to run the water-chemistry lookup. The developer needs a clean way to tell these pieces apart.

The Anthropic Go SDK offers `.AsAny()` for this. It returns the concrete variant behind a value that can take several forms, ready for a Go type switch or type assertion. For blocks in a Claude API response:

```go
for _, block := range message.Content {
	switch block := block.AsAny().(type) {
	case anthropic.TextBlock:
		println(block.Text)
	case anthropic.ToolUseBlock:
		inputJSON, _ := json.Marshal(block.Input)
		println(block.Name + ": " + string(inputJSON))
	}
}
```

`anthropic.TextBlock` exposes `Text`, while `anthropic.ToolUseBlock` exposes `Name` and `Input`. Streaming uses the method at two levels: `event.AsAny()` can resolve to `anthropic.ContentBlockDeltaEvent`, and calling `.AsAny()` on that event's `Delta` can resolve to `anthropic.TextDelta`, which has its own `Text` field.